A technical writer on a Mac is building a helper that checks documentation against the codebase. It should look things up but never execute commands. In Claude Code this is a subagent, a helper with its own context window and a `tools` field listing what it may use.

On macOS, Linux, and WSL, the Glob tool (find files by name) and Grep tool (search contents) aren't in the default tool set. If his subagent names `Glob` or `Grep` in `tools` and omits `Bash`, the tools he listed return, but only for that subagent. Both conditions matter: including `Bash` in the list doesn't meet them. If he later runs this subagent as the main session agent, through `--agent` or the `agent` setting, the listed tools come back for the entire session instead.